**Q: We have a review skill and I'd like a dedicated reviewer subagent in Claude Code. Do I have to pick one, or copy the skill's text into the subagent?**

Neither, because the two features combine, and they do so in both directions. A skill is reusable instructions or knowledge; a subagent is an isolated worker with its own context.

Starting from the subagent: a custom subagent can have its own instructions and can preload specific skills through its `skills:` field, so your reviewer can preload the review skill you already have.

Starting from the skill: a skill can run in an isolated context by using `context: fork`, which keeps its work out of your current conversation.